`join_url` is the meeting link in Zoom's REST API. The Zoom plugin for Claude, a partner-built plugin in Anthropic's knowledge-work-plugins repository, explains when to choose it in its guide "Meeting Links vs Embedding (REST `join_url` vs Meeting SDK)". According to that guide, the link is the right choice when you are sending a user to the Zoom client or the Zoom web client, and you do not need embedded UI inside your application.